**An installed skill shows zero Office Agent sessions**

*We rolled a skill out to everyone using Office Agent, so I assumed each session where it's available would count as usage. The Word figure is still tiny. Is the report broken?*

The assumption is what's off. Get Skill Usage (`GET /v1/organizations/analytics/skills`, Claude Enterprise plan, `read:analytics` API key scope) counts an Office Agent session in `distinct_session_skill_used_count` only when the skill was explicitly activated. Activation means that the model, or the user through the skill's slash command, invoked the skill and read its instructions into context as part of that step.

A skill that is merely installed or listed as available adds nothing. The same goes for skill content that reaches the context without an activation: preloaded, injected by a hook, or read as a plain file.